**How do I configure the Anthropic Go client? I was expecting one big config struct.**

The Anthropic Go SDK follows the functional options pattern. Each function in the `option` package returns a `RequestOption`, which is a closure that mutates a `RequestConfig`. You can supply these values in two places: to `anthropic.NewClient(...)`, where they cover every request the client makes, or as trailing arguments on a single call, where they cover that request.

```go
client := anthropic.NewClient(
	option.WithAPIKey("my-anthropic-api-key"), // client level
)

message, err := client.Messages.New(ctx, params,
	option.WithRequestTimeout(20*time.Second), // this call
)
```

Here `ctx` is a `context.Context` and `params` is an `anthropic.MessageNewParams` value. The options come from the import path `github.com/anthropics/anthropic-sdk-go/v2/option`.